The `access_denied` error reaches a developer's app in at least two approval situations for Linked billing, in beta on the Claude API. In one, the person doesn't have the Admin or Billing role in any Claude organization that's eligible to link, so the approval page has no organization to offer, and the app gets the error if they go back to it. In the other, the person clicks **Cancel**: no connection is made, and the error arrives when the browser returns. The error has other causes as well.